**Fresh start, nothing deployed yet. I see setup instructions for Helm and for Docker Compose, but we use neither. Which do I follow for a Claude Enterprise MCP tunnel if we ship with Kustomize?**

Follow the Helm setup. Despite the name, it covers four tools: Helm, Argo CD, `kubectl apply` and Kustomize. The other path, Docker Compose, deploys the tunnel stack on a Linux host.

For a new install, work through the chosen setup from its start. Your tool also affects certificates: deploying with Kustomize or `kubectl apply` requires your own server certificate, meaning you create the certificate authority (CA), an Owner adds it in claude.ai, and you issue and renew the certificate for the stack's proxy.